**A policy message in a WSL session that keeps running**

A user in a Claude Desktop Code session in WSL (Windows Subsystem for Linux) may see a message about the organization's policy while the session carries on. This means that Claude Code said it doesn't apply the policy values from Claude Desktop and that a limit from the policy is missing. Showing the message and letting the session go on is how the WSL policy status check behaves. That check requires Claude Desktop 18.19841.0 or later.